A first-article inspector has a rejected shaft on the bench and a micrometer whose sticker looks old. She wants to know what details to gather before reporting.

Step 1 of the `ncr-writeup` skill, in Anthropic's Claude for Manufacturing plugin, captures the finding for a nonconformance report in structured form. It records the part and revision, the production work order, the lot, the operation it was found at, the quantity found, the measured or observed condition, who found it, and when, with its timezone.

The measurement is taken as recorded, with its gage. Her old sticker matters here: a characteristic measured on a gage whose calibration has lapsed is a finding of its own. The skill therefore has Claude check the calibration date if one is available, so she should include it with her notes.